**Q: If a DCF was built with the dcf-model skill, the middle cell of the sensitivity grid should tie to the headline price per share, right? And why is it shaded?**

Right. Anthropic's dcf-model skill, in the anthropics/financial-services repository, says the formula output of the center cell in the 5×5 sensitivity grid must equal the model's actual implied share price from the valuation summary. The axes are built symmetrically around the base values, so the center cell is where the base row meets the base column, for example 9.0% WACC and 3.0% terminal growth in the skill's illustration. Claude is told to give that cell a medium-blue fill (`#BDD7EE`) and bold font so that the base case is visually anchored.